**Questions and answers on the S&P Global `earnings-preview-single` skill**

The `earnings-preview-single` skill belongs to the partner-built S&P Global plugin in Anthropic's `anthropics/financial-services` repository and produces an HTML earnings preview for one company.

*Why does the skill write files during research?*
Context window compression is the risk it guards against. Its Intermediate File Rule has Claude run `mkdir -p /tmp/earnings-preview` when Phase 1 starts. From then on, the raw data from each MCP tool call goes into a file in `/tmp/earnings-preview/` immediately after the call returns, before the next call is made.

*Can Claude draft the report from what it remembers?*
The skill does not allow it. Before the HTML report is generated in Phase 7, all intermediate files must be read back into context using `cat` commands. Those files are the single source of truth for every number, quote and source URL, and memory of the earlier conversation is not.

*If a company reports in February, is the quarter Q4 of the previous calendar year?*
Not necessarily, and the skill says never to infer the fiscal quarter from the calendar report date, since many companies have non-standard fiscal years. It cites Walmart: with a fiscal year ending Jan 31, a Feb 2026 report covers Q4 FY2026, not Q4 2025 or Q1 2026.

*Which periods feed the valuation ratios?*
Both kinds of ratio are built from four quarters. LTM (Last Twelve Months) ratios add up the most recent 4 reported quarters. NTM (Next Twelve Months) ratios add up the next 4 quarterly consensus mean EPS (earnings per share) estimates from `get_consensus_estimates_from_identifiers`.

*Would one annual estimate do for NTM?*
No. The skill specifies the sum of four quarterly estimates and rules out a single annual figure.